**What Cowork's safety measures do not fully remove**

Model training and content classifiers are among the safety measures that Anthropic has put in place for Claude Cowork. Cowork's agentic nature, combined with its access to the internet, exposes it to risks that are unique to it. Even with the safeguards, one type of attack has a likelihood above zero, and that type is prompt injection.